At a regional newspaper, Dmitri runs a job that asks Google Drive every few minutes whether reporters have changed anything. He would rather have Drive tell his system when something happens than keep asking on a timer.

The Google Drive API v3 offers `POST /changes/watch` for this. The endpoint reference in the google-drive plugin of anthropics/claude-tag-plugins lists it as push notifications for the changes feed, the cursor-based log of every modification visible to the user. The request goes to `https://www.googleapis.com/drive/v3/changes/watch` with the header `Authorization: Bearer ${GOOGLE_ACCESS_TOKEN}`, plus `Content-Type: application/json` if it has a JSON body.

It is one of three endpoints for the feed, alongside `GET /changes/startPageToken`, which returns the initial cursor, and `GET /changes`, which fetches changes since a cursor. A separate call, `POST /files/{fileId}/watch`, subscribes to changes on a file identified by its ID.